**How does the ai-governance-legal plugin decide whether a system needs an AI impact assessment at all?**

Step 0 of the `aia-generation` skill in anthropics/claude-for-legal handles this. Claude checks the company's own trigger criteria in the practice profile, and it makes five more checks regardless. Does the AI make or materially influence a decision affecting a person, in employment, credit, access, pricing or content moderation? Does it process personal data about individuals? Is it customer-facing rather than purely internal? Does it use a third-party model where the company is the deployer? Is the use case in the elevated or high governance tier, as the practice profile defines them?